**Q: So two Claude Code hooks on the same event can hand data to each other through a temp file, right?**

Not when they run in parallel. The hook-development reference in Anthropic's plugin-dev toolkit shows hook chaining via state, but warns that it works only for sequential hook events, such as PreToolUse followed by PostToolUse. In its example, the first hook analyzes a command and writes a risk level with `echo "$risk_level" > /tmp/hook-state-$$`. The second hook reads that file, falls back to "unknown", and exits 2 with a stderr message if the level is "high":

```bash
#!/bin/bash
risk_level=$(cat /tmp/hook-state-$$ 2>/dev/null || echo "unknown")

if [ "$risk_level" = "high" ]; then
  echo "High risk operation detected" >&2
  exit 2
fi
```